Claude Managed Agents (beta) is stateful by design. Its sessions, which are running agent instances performing a task within an environment, are long-running and resume cleanly after pauses. Three kinds of data are stored server-side for them: conversation history, sandbox state and outputs. This storage is the reason the product is not currently eligible for HIPAA BAA coverage, or for Zero Data Retention outside the self-hosted exception under Legacy ZDR.